**Does every upgrade touch the database?**

*Question:* I'm writing our operations policy for self-hosted Claude Managed Agents. Can I state that all upgrades alter the schema and need a backup?

*Answer:* That would be too broad. A patch release, meaning one where just the third number differs, carries no migration (a change to the database schema). For a patch you may omit the backup and the per-release "From" changes in Anthropic's upgrade guide. Kubernetes deployments can also keep their servers running.

Moving to 0.20.0 from an earlier release is the heavier case. It runs a schema migration that can't be reversed, and the server is unavailable while you switch releases, so that upgrade needs a maintenance window.